**Q: I'm adding `web_search_20260209` to a Claude API request that already runs code with `code_execution_20250825`. Can I leave the sandbox version alone?**

Update it. The current web search and web fetch tools (`web_search_20260209`, `web_fetch_20260209`, and later) require `code_execution_20260120` or later as their code execution version. `code_execution_20250825` is older than that minimum, which leaves `code_execution_20260120` and `code_execution_20260521` among the current versions. Change the `type` of your code execution entry, for example to:

```python
{"type": "code_execution_20260521", "name": "code_execution"}
```

Every model that supports the code execution tool accepts both of those types, and neither needs an `anthropic-beta` header.